`dig +short` is a quick first check after the proxy of a Claude Enterprise MCP tunnel logs `IP validation failed`. It shows what the MCP server's hostname resolves to:

```bash
dig +short docs-mcp.example.corp
```

Swap in your server's hostname, and run the lookup on the proxy's host or, for a Helm install, from a pod in the cluster. IP validation should stay on. The remedy of allowing another address range applies only if the address that comes back is legitimate.